A theming mod for the Code tab of the Claude desktop app can do three things to Claude Code's appearance. It can set the tab's colors, it can pick light or dark mode, and it can put a backdrop behind the conversation. The backdrop does not have to be static, since Anthropic's changelog says that an animated one is also possible.